**The `success` result and `slash_commands` for skills in the Claude Agent SDK**

The `success` result message is how a successful skill run ends in the Claude Agent SDK, and its text carries the skill's output. For a `security-check` skill run against a small Express app with seeded issues, that text held the scan findings, starting with a SQL injection on line 8 of `app.js`. Separately, the `slash_commands` array in the init message includes the skill's name. A skill here means a capability defined in a `SKILL.md` file.